Workflows that depend on managing containers need extra care before they are assigned to an agent in a `cloud` environment of Claude Managed Agents (beta). The sandbox, itself an isolated Linux container on Anthropic-managed infrastructure, offers many utilities ready for immediate use, yet container management is marked with only limited availability. The tool under that caveat is `docker`.